A technical founder has ten minutes before a demo of her Flutter language-exchange app. She cannot test everything and needs a few fast trials that show whether video calling is basically sound.

The Zoom plugin's Video SDK Flutter preflight runbook, kept in the anthropics/knowledge-work-plugins repository on GitHub, lists three quick probes. The first is that token issuance and the join flow succeed once end-to-end. The second is that audio and video publish-subscribe operations complete with the expected callbacks. The third is that leaving and rejoining works without leaked listener or stream state.

She can run them in a single pass: obtain a token and join, send and receive audio and video while watching the callbacks, then leave and join again. Together the probes touch the credentials, event handling and cleanup that the runbook checks in its earlier steps.